A local stdio server has no URL, which leaves nothing to hash into the `{hash}.claudemcpcontent.com` value that Claude checks for an MCP App's shared sandbox origin. A developer who sees a validation failure on such a connector chooses between two paths. Deploying the server as a remote connector makes the feature usable. Keeping the server local means deleting the `ui.domain` field from the app's resource.